**A managed profile that keeps a device off the Enterprise Admin Console**

A managed profile can keep a device off the Enterprise Admin Console, and it is the first thing to look for when the account menu in Claude Desktop on third-party (3P) shows another organization name after a user's data is copied to a new device. If the administrator finds such a profile, they remove it. The user then relaunches Claude Desktop and signs in if the app asks.